**The `*_from_store` read helpers and the `"type"` key**

The `*_from_store` read helpers in the Claude Agent SDK for Python read transcript entries from a `SessionStore`, the protocol that session storage adapters implement. When they re-serialize an entry, they hoist `"type"` so that it is the first key. This keeps the SDK's lite-parse tag scan working even if the backend changed the key order. Postgres `jsonb`, used by the reference adapter `PostgresSessionStore`, is such a backend: it returns shorter keys first, then sorts by byte order.